Whether a developer can give Claude a per-request thinking budget depends on two things: the model and the platform that serves it. Some models accept a budget as an available feature, others accept it with deprecated status, and Claude 4.7 and later models reject it with a 400 error. The feature in question is extended thinking, which a Messages API request turns on through `thinking.type: "enabled"` together with `budget_tokens`. Check the model and platform as a pair before relying on it.